Reviewing her team's infrastructure, a consultant spots what looks like a contradiction: a tracing export is set to send metadata only, yet it still lists a byte limit for prompts and responses. She wonders whether the leftover number is a mistake.

It is expected behavior. In the Anthropic Terraform provider's `anthropic_telemetry_destination` data source, which describes an OpenTelemetry destination, `traces.content_mode` says what exported spans contain and is either "metadata_only" or "content". The field `traces.max_content_bytes` gives the most bytes of content, meaning model prompts and responses and tool inputs and outputs, that one span can contain. A destination whose `content_mode` is `metadata_only` keeps its `max_content_bytes` value. That value applies once `content_mode` is `content`. The number she sees is the size to which the API will shorten longer content if the destination's mode becomes `content`.